Checking subtitles for a whole television season means loading every episode's script at once. The developer of a subtitle-review tool assumed that only the most expensive Claude model could hold that much, and priced the product accordingly.

Capacity is not what the higher price buys. Claude Fable 5.2, Claude Opus 5.6, Claude Sonnet 5.6, and Claude Haiku 5.5 each have a 1M-token context window and 128K max output on the synchronous Messages API. Base prices per million tokens (input / output) are what vary:

| Model | Price |
| :-- | :-- |
| Claude Fable 5.2 | $8 / $40 |
| Claude Opus 5.6 | $4 / $20 |
| Claude Sonnet 5.6 | $2 / $10 |
| Claude Haiku 5.5 | From $0.10 / $0.50 |

The developer can choose on other grounds. Claude Fable 5.2 is built for demanding reasoning and long-horizon agentic work, and Haiku 5.5's figures are starting prices.